**The sharing event shows an empty `audience`. Safe to conclude nobody but the owner can see the artifact?**

Not from that field alone. On a `claude_artifact_sharing_updated` activity in the Compliance API feed (`GET /v1/compliance/activities`), `audience` holds only the artifact's own sharing audience after the change. An empty array tells you that the artifact itself isn't shared with named users, with its organization, or with anyone who has the link. People can still have access in other ways, for example through a folder the artifact is in or through a folder above that one. Changes people make to a folder's sharing appear as `role_assignment_granted` and `role_assignment_revoked` activities on the folder, so check those as well.